**Next steps in the synthetic test data recipe: looping and plan editing**

"Generate synthetic test data for your prompt template," a Claude Cookbook recipe from August 2024, suggests ways to continue once the first test cases exist. A test case here is a set of values that Claude invents for a template's variables. Developers can run the notebook's Python generation code in a loop to get more of them. They can also edit the planning text further, meaning the `<planning>` block in which Claude reasons about who supplies each variable and what a realistic value looks like.